**I enabled one Data Access log type for Claude in my GCP project. Some requests show up and others don't. What did I miss?**

Probably the remaining log types. On Claude Models on Google Cloud (Anthropic managed), different API routes use different Data Access log types, so selecting a single one leaves out routes that use the others.

Open your project's audit log settings, turn on Data Access logs for the `claude.googleapis.com` service, and select all the Data Access log types. Data Access logs are the Cloud Audit Logs type that covers most routes, such as messages, batches and files, and they are off by default, so this step is what gives you a record of those requests.